A DevOps engineer for a music-streaming service deploys self-hosted Claude Managed Agents on Kubernetes with Helm. To add alert emails, he appends a fresh `server:` block to the end of the values file. No error appears, yet settings from the original `server` block seem to have vanished.

Helm keeps only the last of two blocks with the same name, and it shows no error when it drops the first. His new block silently replaced the old one. On Kubernetes, the email settings for self-hosted Claude Managed Agents go under `config` in the existing `server` block:

```yaml
server:
  # existing server values stay here
  config:
    mail:
      host: smtp.example.com
      from: cma-server@example.com
      recipients:
        - alerts@example.com
      username: mailer
    console:
      url: https://cma.example.com
```

He removes the appended block, merges these lines into the original, and applies the change.